**Keeping state between MCP tool calls**

A server that opens a database transaction in one tool call and continues it in another cannot count on the connection to link the two. Specification version 2026-07-28 of the Model Context Protocol (MCP) defines no session at the protocol level. Shopping carts and open browser contexts face the same problem. According to the specification's non-normative advice, the server should expose a tool that creates the state and returns an identifier for it, and later tools should take that identifier as an argument. This identifier is called an explicit handle.